**Q: Our Code sessions in Claude Desktop sometimes hang for minutes, show a Continue option, and then end the turn. We're a third-party deployment behind a gateway. What changed?**

This matches a breaking change in Claude Desktop v6.28899.2 (2026-11-19) for third-party (3P) deployments. On Gateway connections, the safety check for Auto mode, which is Code's default mode, moved to your gateway's provider. When the check returned no result, Code waited five minutes for someone to pick Continue and then ended the turn.

Administrators had two responses: check the gateway, or set `inferenceGatewayAutoModeServerChecks` to `false`. One exception applies to that key. If a Claude apps gateway serves your settings, don't add it to `gateway.yaml`, because the gateway won't start.